# Troubleshooting action buttons in the email-agent chat

These entries cover the TypeScript chat client in the Actions Specification (v2) of the Claude Agent SDK email-agent demo. An action instance is an operation that the agent filled with parameters and that appears as a one-click button.

**No buttons appear under a message.** `MessageRenderer` (`client/components/MessageRenderer.tsx`) guards the button row with this condition:

```typescript
{message.actions && message.actions.length > 0 && (
  <div className="flex gap-2 mt-3 flex-wrap">
    {message.actions.map(action => (
      <ActionButton
        key={action.instanceId}
        action={action}
        onExecute={handleActionExecute}
      />
    ))}
  </div>
)}
```

A missing or empty array leaves only the message content. Check upstream: instances come into being when the agent's response includes `actions` metadata beside its `content`, which the backend `Session` class handles before the system renders buttons automatically.

**A button is blue when red was expected.** `ActionButton` picks blue for `primary`, gray for `secondary` and red for `danger`, and it treats an unset `style` as `primary`. Inspect the instance's `style`.

**A button shows "..." and ignores clicks.** Its `loading` prop is true, which disables the button and replaces `action.label`. The reverse case, a button that never shows "...", matches the code above, where `MessageRenderer` passes no `loading` prop.

**The description is not in the button text.** That is intended: `action.description` is set as the `title` attribute, and only the label is displayed as text.

**It is unclear which WebSocket messages to look for.** The client sends a single action message type, `execute_action`; on a click, `handleActionExecute` calls `sendMessage` from `useWebSocket()` with that type, the `instanceId` and `message.sessionId`. The other three types, `action_templates`, `action_instances` and `action_result`, come from the server.